**Looking at a Plugin installation setting in the response, how can I tell if it covers everybody or just one group?**

Read the `target` field, which says whose setting it is. In the Plugins API for Claude Enterprise organizations, `target` is an object with one of two shapes. When its `type` is `"organization"`, the setting is the Plugin's own organization-wide setting, and the target is every member of the organization:

```json
"target": {
  "type": "organization"
}
```

When its `type` is `"rbac_group"`, the setting is a single RBAC Group's own, and the object also has an `rbac_group_id` string with that group's ID. Branch on `target.type` first, since `rbac_group_id` belongs only to the group shape.